**Managing the workspace list of a telemetry destination**

Managing a telemetry destination's workspace list in the Claude API comes down to three tasks: reading the list, adding an entry and removing an entry. The beta organization endpoints provide one operation for each task. Reading is done with List Telemetry Destination Workspaces, a `GET` request. Adding is done with Add a Telemetry Destination Workspace, a `POST` request, and removing with Remove a Telemetry Destination Workspace, a `DELETE` request. Each of the three paths begins with the same prefix:

```
/v1/organizations/telemetry_destinations/{destination_id}/workspaces
```

The add and remove operations append `/{workspace_id}` to this prefix.